**Does using BioRender through Claude eat into my BioRender usage?**

*I've been holding back on asking Claude to look up BioRender templates because I figured every request gets metered. Am I right to ration it?*

Searches don't need rationing. With the BioRender connector in Claude, searching is free on all BioRender plans, so you can ask Claude to look through BioRender's template library for a poster or a graphical abstract as part of normal work.

Drafting is treated differently. When you ask Claude to draft a new figure through the connector, whether from a description, a sketch or a template, that draft counts toward your BioRender AI usage. If you are watching that usage, the drafting requests are the ones to track.